The refusal-fallback examples in Anthropic's SDK repositories demonstrate two approaches to falling back after a refusal. The client-side approach registers middleware and deals with fallback state. The server-side approach uses the `fallbacks` parameter. Both are shown in runnable programs under `examples/` for Python, TypeScript, Java, Go, Ruby, C# and PHP, so a developer can read the exact syntax of each in a single language. The Rust SDK repository does not ship these examples.